**I figured the Gmail connector was a remote MCP server like any other, so I added its URL with `claude mcp add`. Signing in gives `is Anthropic-hosted and doesn't support local OAuth`. Now what?**

The Anthropic-hosted Microsoft 365, Gmail, and Google Calendar connectors have to be connected on claude.ai. Adding one's URL with `claude mcp add` or in `.mcp.json` and trying to sign in from Claude Code produces that error.

Remove the entry you created:

```bash
claude mcp remove <name>
```

Then connect Gmail at claude.ai/customize/connectors. The connector appears in Claude Code automatically, provided your claude.ai subscription login is the active authentication method.